**Q: I'm new to the Claude API and want to define a type for what I get when I fetch one model. What does the response look like at the top level?**

The beta Get a Model endpoint, `GET /v1/models/{model_id}`, returns a `BetaModelInfo` object. Its example 200 response has twelve top-level fields: `id`, `allowed_fallback_models`, `capabilities`, `created_at`, `deprecated_at`, `display_name`, `lifecycle`, `line`, `max_input_tokens`, `max_tokens`, `retires_at` and `type`.

In that example, `type` has the value `"model"`, `allowed_fallback_models` is an array, and `capabilities` is a nested object. The fields `created_at`, `deprecated_at` and `retires_at` appear as timestamp strings, while `max_input_tokens` and `max_tokens` appear as numbers.